**`products[]=claude_code&group_by[]=actor` on the cost endpoint**

Sent to `GET /v1/organizations/analytics/cost`, the cost endpoint of the beta Usage and Cost Analytics API, these parameters return per-user cost for Claude Code. The first limits results to the Claude Code product, and the second groups them by actor, the identity behind each request. Claude Console organizations can also use the Claude Code Analytics API, which reports per-user Claude Code activity and estimated cost.

```
products[]=claude_code&group_by[]=actor
```